Promoting someone to Admin, Owner, or Primary Owner in a Claude Enterprise organization, or taking one of those built-in roles away, is work reserved for Owners and Primary Owners. Other Owners can be managed only by an Owner. A member whose role is set to "Custom" doesn't gain this ability from the admin permissions on their custom roles, because those permissions exclude granting and revoking the three built-in roles.